**The bucket name I chose for EFS is taken, and my CloudFormation stack failed. Now what?**

*First time connecting an S3 bucket for Enterprise Frontier Safeguards. How do I recover and pick a different name?*

Clean up on both sides, then begin again. With customer-owned storage for Enterprise Frontier Safeguards (EFS, in beta), a CloudFormation deploy that fails on a taken bucket name calls for these steps:

1. Delete the failed stack in AWS CloudFormation.
2. Delete the storage destination, which is the bucket's entry under **Storage destinations** in the Claude Console.
3. Connect a new storage destination, entering a different bucket name.

The new name goes in through the new storage destination, so both deletions are part of the fix.